By reference or by value: that distinction decides which beta a mid-conversation tool change needs on Claude Platform. A change by reference is covered by `mid-conversation-tool-changes-2026-07-01`. A change by value calls for the beta listed on four platforms, namely Microsoft Foundry, the Anthropic-managed Claude Models on Google Cloud, Claude Platform on AWS and the first-party Claude API. That beta is `inline-tools-2026-09-15`, and since it accepts by-reference changes as well, one value serves both styles on those platforms.